Omar teaches high school chemistry and keeps his worksheets in one directory. He is setting Claude up to work with those files and is unsure where the directory name belongs: he first guessed an environment variable.

For the Filesystem server, an official Model Context Protocol (MCP) reference server offering secure file operations with configurable access controls, the path is an argument. It follows the pinned package name in `args`:

```json
{
  "mcpServers": {
    "filesystem": {
      "command": "npx",
      "args": [
        "-y",
        "@modelcontextprotocol/server-filesystem@2.4.1",
        "/path/to/allowed/files"
      ]
    }
  }
}
```

Omar swaps `/path/to/allowed/files` for his worksheet directory, and this entry has no `env` object. He keeps the version exact, checks npm for the current release and updates the pin when a security fix appears. The pin does not cover the package's dependencies.